Three times a developer at an online furniture marketplace has replaced her key, convinced that it is broken. The same key lists activities without trouble through `GET /v1/compliance/activities`, but her attempt to read the transparency log returns a 404 whose message is only `Not found`.

On most Claude Compliance API endpoints, that bare `not_found_error` points to a missing key, a key of an unaccepted type, or a path that does not exist. The transparency log endpoints add another possibility: with a valid key, the response can mean that there is no log this key can read.

Before concluding that, she should confirm that the key travels in `x-api-key`, begins with `sk-ant-api01-` or `sk-ant-admin01-`, and that the path is correct. A deactivated or expired key of those types would return 401. With those checks passed, the transparency log guide's list of errors is the next place to look.